**Forum thread: "TypeError when I index into a Claude model object"**

**Question.** I call the Claude Models API through the Python SDK and want to log a few feature flags. With curl I see nested JSON such as `"image_input": {"supported": true}`, so I wrote this, and it crashes:

```python
m = client.models.retrieve("claude-opus-4-8")
print(m["capabilities"]["image_input"]["supported"])
```

**Accepted answer.** The Python SDK does not hand you a dictionary. Every field of the model, `capabilities` included, is a typed attribute, so square brackets raise `TypeError`. Use dots all the way down. You also need a guard, because `capabilities` is allowed to be `None`:

```python
m = client.models.retrieve("claude-opus-4-8")
if caps := m.capabilities:
    print(caps.image_input.supported)              # vision
    print(caps.structured_outputs.supported)
    print(caps.thinking.types.adaptive.supported)  # adaptive thinking
    print(caps.context_management.supported)
```

The `:=` assigns the object to `caps` and skips the block when there is nothing to read. The value you want is always `.supported` at the end of the path.

**Comment.** Does vision support imply structured outputs support?

**Reply.** They are two separate flags, so read each one. For `claude-opus-4-8` the Models API reports `true` for both `image_input` and `structured_outputs`.

**Comment.** I got past the first guard and still hit a `None` under context management.

**Reply.** That is possible one level down. `caps.context_management.supported` tells you whether the model supports context management, but the entry `context_management.compact_20260112` can be `None` by itself. Test it before using it:

```python
if caps := m.capabilities:
    compact = caps.context_management.compact_20260112
    if compact is not None:
        print(compact)
```